**I've written plenty of APIs and my toy MCP server runs fine with Claude Code. What should shape the design of a production one for Claude?**

Plan it around what Claude's client supports. Three areas to cover are authentication, result size limits, and timeouts. An MCP server supplies tools that Claude calls, so look up the client's size limits and timeouts before deciding what your tools return and how long they run. Authentication needs attention because a minimal server, such as the `roll_dice` example in Anthropic's quickstart, lets anyone who can reach it call its tools, and sign-in should be in place before real users connect. For claude.ai, the Claude desktop and mobile apps, and Cowork, also plan on hosting at a public HTTPS URL.